A cache read, in Claude prompt caching, is billed as a fraction of the model's base input price, and the fraction depends on the model:

| Model | Multiplier | Price |
|---|---|---|
| Claude Fable 5.2 / Mythos 5.2 | 0.025× | $0.20/MTok |
| Claude Fable 5.1 / Mythos 5.1 | 0.025× | $0.25/MTok |
| Claude Opus 5.6 / Opus 5.5 | 0.05× | $0.20/MTok |
| Claude Sonnet 5.6 / Sonnet 5.5 | 0.05× | $0.10/MTok |
| Most models | about 0.1× | varies with base input price |

MTok means one million tokens.